You can still keep real keys away from an agent when you host its sandbox yourself in Claude Managed Agents (beta). Operate a proxy that handles outbound requests and exchanges each placeholder value for the true secret at egress, the point where a request leaves. Doing so stands in for the `environment_variable` vault credential type, which performs that substitution but does not yet work with self-hosted sandboxes.